**Allow images and PDFs by URL: effects on Messages and batches**

**Allow images and PDFs by URL**, a Claude Console setting on the Claude API, Claude Platform on AWS, and Claude Models on Google Cloud (Anthropic managed), blocks `url` sources when off. A Messages API request holding such an image or PDF fails with `organization_media_urls_disabled`, and each such request inside a message batch returns an `errored` result. Sources using `file_id` or base64 are unaffected, so this Python content block still works:

```python
{
    "type": "image",
    "source": {
        "type": "base64",
        "media_type": "image/png",
        "data": image1_data,
    },
}
```